# Decision guide: which audit and retention features cover Claude for Outlook?

An administrator who wants visibility into Claude for Outlook, the add-in for Outlook mail and calendar, has several Claude features that sound alike. Only some of them cover this add-in, and the plan matters.

| Feature | Applies to Claude for Outlook? | Condition |
|---|---|---|
| Custom OpenTelemetry collector | Yes | Enterprise organizations |
| Compliance API | Yes | Enterprise organizations with the Compliance API enabled |
| Enterprise audit logs | No | The add-in is not included |
| Custom data retention settings | No | The add-in does not inherit them |

**To feed a monitoring system**, use an OpenTelemetry collector. An Enterprise organization can route the add-in's audit telemetry to its own collector and integrate it with a SIEM (security information and event management system) or an observability platform.

**To reach sessions through the Compliance API**, confirm that the API is enabled for the Enterprise organization. Claude for Outlook sessions are then included with no additional setup, and the same Compliance Access Keys apply. The Compliance API and Enterprise audit logs are separate features, so the add-in's absence from audit logs says nothing about Compliance API coverage.

**To know how long data is kept**, rely on the add-in's own rule. Anthropic's backend deletes inputs and outputs within 30 days of receipt or generation. Exceptions are described in Anthropic's privacy article "How long do you store my organization's data?". A custom retention period configured for the organization does not carry over.

**On Pro, Max, or Team plans**, observability and audit export are not available.